**My understanding is that the main pass over the contracts in Contract Reasoning has no tools, yet its output gets checked as strictly as an agent's. Is that right?**

Yes, on both points. In the Contract Reasoning skill of the Claude for Healthcare plugin, that main pass is called the sweep, and `sweep.mjs` performs it by running one toolless `claude -p` extraction per document. Each extraction session is spawned with every tool disabled (`--disallowed-tools "*"`), so it can emit findings and nothing else.

The rows it produces are verified through the engine, the plugin's local MCP server, exactly like rows written by the reader agents that handle rescue work. A quote that isn't verbatim in the document is refused at insert.